The pricing calculator for a moving company's chat assistant seems broken. The developer described a quote tool to Claude through the Python SDK, the response shows Claude asking for that tool with sensible arguments, and yet no price appears anywhere.

Nothing has failed: this is how client-side tool use works in the Claude API. A tool definition performs no calculation and no action. Its job is to let Claude tell the application that a tool should be used, along with the arguments Claude chose. The application's own code has to do the work.

Anthropic's car insurance chatbot example pairs its `get_quote` definition with an ordinary Python function of the same name. The application calls it with the arguments Claude supplied, held in `func_params`:

```python
premium = get_quote(**func_params)
```

The moving company needs an equivalent function that computes the price, and its result then goes back to Claude.